**Q: Which write actions slip past verb-prefix wildcards in a deny statement? I'm auditing environment and webhook permissions on Claude Platform on AWS.**

Look for two AWS IAM actions in the `aws-external-anthropic` namespace whose names start with less common verbs.

`ProcessEnvironmentWork`, which lets a self-hosted sandbox worker handle environment work items, is not matched by `Create*`, `Update*`, `Delete*` or `Archive*`.

`RotateWebhookSecret`, which regenerates a webhook's signing secret, is not matched by `Create*`, `Update*` or `Delete*`.

A deny made only of those patterns therefore leaves work processing and secret rotation allowed for a principal that has been granted them. Name both in the deny:

```text
aws-external-anthropic:ProcessEnvironmentWork
aws-external-anthropic:RotateWebhookSecret
```